# Fixes that remove content: what Claude stops receiving

Several 400 errors in Claude Messages API requests with async tools are fixed by deleting something. The request then passes, but Claude doesn't receive the deleted output.

## Content beside `tool_reference` blocks

A tool result with `tool_reference` blocks can't also contain text, an image or a document. Mixing them returns `cannot be mixed with other content`, and the fix strips the other blocks. In a running result (`status: "running"`) or a late result (one sent after the call's first result), the error is ``a `tool_result` that holds a `tool_reference` block`` instead. Avoid both by giving such a call one final result after the tool finishes, with only those blocks in it.

## Results whose call is missing

A late result depends on its call and that call's results being in `messages`. Trimming the history can remove them, as can dropping the messages before a `compaction` block, and the API then returns ``unexpected `tool_use_id` found in `tool_result` blocks``.

Before deleting anything, rule out the two other reasons for finding no matching `tool_use` block. The `tool_use_id` may be wrong, in which case you correct it. A message thread may contain the call, in which case the late result goes before any text in the continue request's first message. If the messages really are gone, restoring them from your own copy loses nothing. Without a copy, every result of that call has to be dropped.

## Getting the output back to Claude

Removed output can return through a later tool call. For example, an indexing service can offer a status tool that reports the job's outcome when Claude calls it.